`stop_reason`, `block.input` and the resolved file path are the three checkpoints for a tool call in a Python manual loop that streams Claude API tool use with `eager_input_streaming`. First, the turn's `stop_reason` has to equal `"tool_use"`. Second, `block.input`, the parsed arguments, has to hold the types the tool expects, because the server does not validate input that is streamed eagerly. Third, any file path the model supplied has to resolve inside the project root. The second checkpoint cannot stand in for the third, since a path that leaves the project is still a string and passes the type check.